Adding an entry to one of the catalogs in AGRI, the cloud farm-management platform, is something Claude does with a tool named after that catalog. Employees are added with `agri_create_employees`, products with `agri_create_products`, providers with `agri_create_providers`, and paddocks with `agri_create_paddocks`. Warehouses, cost centers and task types use `agri_create_warehouses`, `agri_create_cost_centers` and `agri_create_task_types`. The Claude marketplace connector that supplies these seven tools is agri-mcp.tcit.cl.